**Only selected roles** applies a two-part test to each member in Claude Enterprise Inference hooks: the member must be set to **Custom roles** and must be assigned a selected role. Only then do that member's requests reach the AI security server. Someone set to **User**, **Owner** or **Primary owner** isn't inspected, even when assigned a selected role. If no member passes the test, no one is inspected. A custom role whose **Capability access** is **All capabilities** or **All generally available** counts only when you select it.